Cyera's semantic layer is a set of defined and documented tables that sits over the company's go-to-market and enterprise data in Snowflake. Steve Klementowski, VP of AI at the AI security company, said in a Claude customer Q&A that Cyera's data engineering team built the layer and that the company connected it directly to Claude. He put the size of the data at 30 or 40 tables and described all of them as "very well defined and documented."